**`InvalidParamsError` for MCP tools**

`InvalidParamsError` (JSON-RPC code `-32602`) covers two tool-related cases in version 2026-07-28 of the Model Context Protocol (MCP). The first is an unknown tool name. The second is a request that does not satisfy the `CallToolRequest` schema. Invalid tool arguments do not produce this error; they are instead reported as tool execution errors, with `isError` set to true.

```json
{ "code": -32602, "message": "Unknown tool: invalid_tool_name" }
```

```json
{ "code": -32602, "message": "Invalid params for tools/call: 'arguments' must be an object" }
```